**Pointing at a location or element in the Claude browser toolset**

There are two ways to tell the Claude Messages API browser toolset where to click: a point in the viewport or a reference to an element. A point is measured in the frame of a full-viewport screenshot, with `x` from the left edge and `y` from the top edge, in pixels, neither below 0. That form is `BrowserCoordinateTarget`, marked `type: "coordinate"`; the reference form is `BrowserRefTarget`. The union of the two is named `BrowserClickTarget`.

```json
{"type": "coordinate", "x": 0, "y": 40}
```

```json
{"type": "ref", "ref": "ref_7"}
```